Only allowed calls get through to an internal Model Context Protocol (MCP) server whose tools a Claude Managed Agents (beta) agent uses as custom tools. The self-hosted sandbox worker sits in the middle, holding an open MCP session and relaying permitted calls along it. No special MCP event is involved on the agent's side, since the ordinary custom tool pair does the work: the request shows up as `agent.custom_tool_use`, and the server's answer returns from the worker as `user.custom_tool_result`.